**Git under Claude Code 2.1.325: four situations compared**

What happens to a git command in Claude Code 2.1.325 depends on where and how it runs.

| Situation | Behavior in 2.1.325 | What follows |
|---|---|---|
| Read-only git command in a repository that isn't the project's or one the user trusted | Claude Code asks first | Naming the repository with `--add-dir` removes the prompt; the `additionalDirectories` setting does not |
| Sandboxed `git checkout`, `git stash` or autostash pull that cannot update protected files, such as those in `.claude` | A note for Claude was added for this case | Claude gets the note when the update fails |
| Isolated worktree session or agent | `git bisect run`, `git maintenance register\|start` and `scalar`'s set-up commands are refused | The session or agent is told what still works |
| Local git commands that Claude Code runs | The mTLS (mutual TLS) client key's passphrase is kept out of their environment | Ripgrep and the sandbox runtime's helper programs are treated the same way |

The second row relates to a wider sandbox rule. Sandboxed writes to `.claude` settings, skills, agents, commands and hooks are refused in added directories as of this version, matching the existing treatment of the launch folder.

A worktree is an additional working copy of a git repository, and one more change applies to it. EnterWorktree refuses a path from a `WorktreeCreate` hook if that path passes through a symlink inside the project; the hook should print the real path.

On credentials, the release made a parallel change: programs that the sandbox starts for its own use, its network bridge among them, no longer have Claude Code's sign-in tokens and API keys in their environment.